**Signing out of a tool that was connected on claude.ai**

Leila, a product manager, linked a work app to her account on claude.ai some time ago and also uses it from Claude Code. She has moved to another team and wants to log out of that app, but she isn't sure where the control lives.

What Leila has is a claude.ai connector, and its sign-out happens on the web. She disconnects it at [claude.ai/customize/connectors](https://claude.ai/customize/connectors).

The procedure differs from the one for an ordinary MCP (Model Context Protocol) server in Claude Code. For such a server, signing out means selecting it in `/mcp` and choosing **Clear authentication**, which deletes its stored tokens. For a claude.ai connector, the way to sign out is to disconnect it on that connectors page.